**Who sets up the intent home**

The intent home, the shared and version-controlled location for `intent.md` proto-specs in Anthropic's AI-native SDLC playbook, is set up once by the platform or engineering team. A technical team member has two jobs in this setup: standing up the home and deciding who can write to it. The write-access decision matters because many contributors will come from across the organization.